**A teammate says only 429s get retried by Anthropic's Rust client. True?**

*He wants to add our own handling for server errors and dropped connections because of it.*

He's mistaken for most calls. The Anthropic Rust SDK (beta) automatically retries all of these:

- connection errors
- timeouts
- 408 Request Timeout
- 409 Conflict
- 429 Too Many Requests
- 5xx server errors

Two exceptions matter. First, when a response carries an `x-should-retry` header, set to `true` or `false`, the SDK obeys that header and not the status code. Second, his rule is close to right for some create methods, such as `client.messages().batches().create()`. The SDK retries those only after a 429 or when it can't connect, which avoids duplicate resources. By default a request gets up to two retries.